# Decision guide: is a request in scope for procedure-coding?

The procedure-coding skill, part of Anthropic's experimental Claude for Healthcare plugin, assigns CPT and HCPCS Level II procedure codes from encounter documentation. Four questions, based on the skill's README, sort a coding request.

**Is the request for a diagnosis code?** Then it belongs to the sibling skill `icd10-cm`, which handles the diagnosis side in the same plugin. Procedure-coding deals with procedure codes.

**Does the service fall in a covered category?** The skill covers E/M (evaluation and management), procedures and surgery, lab and pathology, imaging, and medicine services. For HCPCS Level II, it covers supplies, devices, observation services and screening services.

**Is the request for a CPT Category II tracking code?** These codes are in scope, with a gate: they are limited to a quality-reporting context.

**Does the answer turn on a payer's rules?** If so, the skill leaves it out. Four items are excluded:

- modifiers
- NCCI (National Correct Coding Initiative) bundling edits
- MUE (medically unlikely edit) units
- payer-specific code substitutions

The README gives one reason for all four. They depend on payer rules, and those rules are not present in the clinical documentation.

A request that asks both for the code of an imaging study and for the modifier to attach to it therefore splits in two. The imaging code is within the skill's scope, and the modifier is outside it. Even for in-scope requests, the plugin is not validated for clinical use, and it should not drive patient-care or coverage decisions without qualified human review.